**Specification: alert rules for unexpected callers of EFS resources on AWS**

*Scope.* An organization on Enterprise Frontier Safeguards (EFS, a beta feature of Claude Platform) stores data in its own Amazon S3 bucket and encrypts with a customer-managed key whose calls appear in AWS CloudTrail. It learns who reaches each resource from its own logs.

| Rule | Events examined | Expected caller |
| --- | --- | --- |
| A | `AssumeRole` calls into the IAM roles that the bucket setup created | The Anthropic AWS account named in the setup file; the Claude Console's files name `804820989669` |
| B | Calls to the key from outside the team | `userIdentity.accountId` `915198916910`, with a `userIdentity.principalId` that ends in `:anthropic-cmek` |

*Requirement 1.* Rule A reads CloudTrail **Event history** in `us-east-2`. The bucket's own region has no bearing on this choice.

*Requirement 2.* The two rules keep separate expected accounts. A single shared list would accept the key's account on the bucket's roles, and the bucket's account on the key.

*Requirement 3.* Rule B tests both fields. The identity to expect is the one named on the setup page for the key's service, and in CloudTrail it shows the account ID and the principal suffix together.

*Requirement 4.* When either rule finds another caller, the on-call engineer contacts the Anthropic account team.

*Out of scope.* Rule A covers role assumption only. A record of object reads, writes and deletes in the bucket requires logging that is set up as an additional step, and it would need its own rule.